An architecture firm wants an agent that reads floor plans and a materials spreadsheet, then writes a cost summary. The prototype copies file contents into the prompt by hand, and the firm hasn't yet chosen where to run Claude.

Managed Agents combined with the Files API replaces the copying. Uploaded files can be mounted in the session's sandbox as session resources, read-only under `/mnt/session/uploads`. Alternatively, a `user.message` event can refer to a `file_id` in an `image` or `document` block. Anything that the agent writes to `/mnt/session/outputs/`, such as the summary, can be downloaded with the Files API.

Three platforms offer this for all models: the Claude API, Claude Platform on AWS, and Claude Models on Google Cloud (Anthropic managed). Microsoft Foundry (hosted on Anthropic) is not one of them, so the firm's shortlist for this design has three names.